**I'm automating vault setup for workload authorization grants from a CI pipeline. What can the job authenticate with, and what role is required?**

Three methods work: CLI sign-in, Workload Identity Federation, or a Developer API key. Admin API keys aren't supported for this, so leave them out of the pipeline.

You also need permission to create vaults and credentials in the workspace where your Claude Managed Agents agents run. Which role provides it depends on the workspace:

- **Default Workspace:** the `developer` organization role.
- **Any other workspace:** the Workspace Developer role.

Workload authorization grants, which let an agent call an OAuth-protected MCP server under its own identity, are in beta, and your organization must request access first.